**A `text` block filled from a local file (Python)**

A `text` content block can carry a whole text file to Claude with no Files API upload. The Python SDK code below creates a client, reads `document.txt` into `text_content`, and embeds that string together with the instruction in one block of a Messages API request. The closing loop prints only the reply blocks whose `type` is `text`.

```python
client = anthropic.Anthropic()

with open("document.txt") as f:
    text_content = f.read()

response = client.messages.create(
    model="claude-opus-5-6",
    max_tokens=1024,
    messages=[
        {
            "role": "user",
            "content": [
                {
                    "type": "text",
                    "text": f"""Here's the document content:

{text_content}

Please summarize this document.""",
                }
            ],
        }
    ],
)

for block in response.content:
    if block.type == "text":
        print(block.text)
```